**Citations in Claude's legal summaries: possible?**

Possible, and you get them by asking. Claude can be prompted to include accurate citations for all the legal points that a summary references, so put that instruction in your prompt. Citations make it easier for legal professionals to review the summary and verify the information in it. They matter more in legal work than a casual summary might suggest, because proper attribution and citation are crucial for credibility and for compliance with legal standards. If your project needs precise citations, that need is one of the key indicators for using an LLM such as Claude for legal summarization.